**API** under **Organization settings** in claude.ai opens the page for creating an Enterprise Admin API key, the admin credential of a Claude Enterprise organization. Its address is https://claude.ai/admin-settings/api-access. After signing in and opening the page:

1. Find the **Keys** section and click **Create key**.
2. Name the key.
3. Select its scopes.
4. Click **Create**.

A key made here is for that one organization only.